When US-only processing is no longer a requirement, a Claude Platform workspace carried over from the legacy opt-out can switch to global routing, which offers better performance and availability. In the Claude Console, open `platform.claude.com/data-controls/residency` and select the workspace. Under **Inference geo**, include `"global"` in the **Allowed** menu, choose it in the **Default** menu, then click **Save** and **Confirm**. These two menus correspond to the workspace settings `allowed_inference_geos` and `default_inference_geo`. If they are missing or disabled, ask an organization admin.